**What is the webhook event for a deployment that resumes after a pause?**

*I wrote a case for `deployment.resumed` in my Claude API webhook handler and it never matches. I've got `deployment.paused` covered already. What's the opposite called?*

It is `deployment.unpaused`. The Claude API's beta webhooks define six deployment event types, and `deployment.resumed` isn't one of them. The complete set is `deployment.created`, `deployment.updated`, `deployment.paused`, `deployment.unpaused`, `deployment.archived` and `deployment.deleted`. Every one of them carries `deployment_id`, which identifies the deployment that triggered the event. Compare these names against `data.type` in the payload, as in this Python check:

```python
data = payload["data"]
if data["type"] in ("deployment.paused", "deployment.unpaused"):
    print(data["type"], data["deployment_id"])
```